Everything at a podcast hosting company ships as Kubernetes manifests assembled with Kustomize, and small fixes go out with `kubectl apply`. A developer wants to deploy the link between Claude and the internal episode catalog the same way, and assumed the software would produce its certificates for him.

MCP tunnels in Claude Enterprise do support both deployment methods, with a condition: deploying the tunnel stack (the tunnel software you run) with `kubectl apply` or Kustomize requires your own server certificate. The setup token option and the "your own CA" option, which leave that certificate to the stack's setup component, don't meet it.

He creates the certificate authority (CA) and issues the server certificate for the stack's proxy. An Owner or Primary Owner adds the CA in claude.ai. The Helm setup guide also covers `kubectl apply` and Kustomize, so he follows it from its start and plans to renew the certificate himself.